**What happens if two agents end up with the same name? Could Claude's follow-up go to the wrong one?**

Claude Code guards against that. The `SendMessage` tool, which Claude uses to message agents by ID or name, checks that a name still refers to the same agent it reached earlier in the conversation. If a newer agent has taken the name, for example a re-spawned background agent that reused it, Claude Code refuses the send instead of delivering it to the wrong agent. The error reports which agent the name now reaches, so Claude can retarget the message.

This check covers the current conversation only, and running `/clear` resets it.